A tool's output sent to the Claude API's beta Messages endpoint is not limited to text. An image, a document, a search result, a `tool_reference` block or a `browser_state` block can be returned in an array, as can ordinary text blocks, six block kinds in all. Simple output can skip the array and be a bare string. Either form goes in the optional `content` field of the `tool_result` block (`BetaToolResultBlockParam`).

```json
{
  "type": "tool_result",
  "tool_use_id": "chart-2",
  "content": [
    {"type": "text", "text": "Chart attached"},
    {"type": "image", "source": {"type": "url", "url": "https://example.com/chart.png"}}
  ]
}
```